**Q: If a DPA is exempt from CCPA because the data is GLBA-covered, doesn't that mean the restrictions fall away? How does Anthropic's privacy-legal plugin see it?**

They don't fall away, according to the plugin's dpa-review skill in the claude-for-legal repository. A Data Processing Agreement (DPA) that is "exempt" from CCPA under § 1798.145(e) because it is GLBA-covered remains subject to the GLBA restrictions. As the skill puts it, "the CCPA exemption moves the governing framework, it doesn't eliminate it." This illustrates the skill's broader point about federal sectoral overlays, meaning federal regimes such as GLBA, HIPAA, FERPA and COPPA that attach to particular categories of data. Such an overlay usually supplies the controlling substantive restriction and is not just an exemption from a state consumer privacy law.